The **Connection** section of an MCP tunnel's detail page in the Claude Console holds three controls for the tunnel token, the secret that your tunnel stack dials in with. The eye icon (**Show token**) fetches the token. The copy icon copies it so you can place it in the stack's secret store. **Rotate token** invalidates the current token and issues a new one. Your organization's Compliance API activity log records every reveal and every rotation. MCP tunnels are in research preview on Claude Platform.